Exactly two situations let a Claude Managed Agents client stop reading the stream after sending `user.interrupt`. Either the session has terminated, or it has gone idle without waiting on the client for anything. An idle session that still expects a client-side event, such as a tool confirmation, fits neither case, so reading continues. The stop reason that marks this third situation is `requires_action`. In TypeScript, the exit test can be written as one expression:

```ts
for await (const event of stream) {
  const done =
    event.type === 'session.status_terminated' ||
    (event.type === 'session.status_idle' && event.stop_reason.type !== 'requires_action')
  if (done) break
}
```